**Q: I'm new to the email-agent demo in Anthropic's claude-agent-sdk-demos repository. Can a listener give me a morning overview of my inbox, or do listeners only react when a message arrives?**

It can give you the overview. Listeners are TypeScript files that export a `config` and a `handler`, and they can be triggered by time as well as by mail events. The example `agent/custom_scripts/listeners/daily-summary.ts` summarizes unread emails every morning at 9am by using the `scheduled_time` event:

```typescript
export const config: ListenerConfig = {
  id: "daily_summary",
  name: "Daily Email Summary",
  description: "Shows a summary of unread emails every morning at 9am",
  enabled: true,
  event: "scheduled_time"
};

export async function handler(
  data: { timestamp: Date },
  context: ListenerContext
): Promise<void> {
  // build and send the summary
}
```

The handler signature differs from that of an `email_received` listener. Its first argument is `data: { timestamp: Date }` instead of an `Email`, followed by the `ListenerContext`.